**How does the automated project tracker at Miro work? Does Claude Cowork write to the board without anyone looking?**

A person reviews the changes first. Betty Woods, Scaled Success Lead for Global Programs at Miro, built the workflow to track her team's projects in a Miro table. A Claude Cowork scheduled task runs every Friday morning, pulls context from her Slack DMs, emails, calendar and chat sessions throughout the week, and suggests updates for the table. Woods spends a few minutes reviewing those suggestions, and Cowork then pushes the updates directly to the board. She said she was able to automate the workflow this far because Cowork integrates directly with Miro.